An intern's hand-written diagram code has a flaw: the connecting lines run over the top of the circles and cover them. The fix is drawing order, and the concept-map template of the playground skill shows it. That skill belongs to the Playground plugin in Anthropic's repository anthropics/claude-plugins-official and creates playgrounds, self-contained interactive HTML files. The template renders concepts (nodes) and relationships (edges) on a `<canvas>` element with this function:

```javascript
function draw() {
  ctx.clearRect(0, 0, W, H);
  edges.forEach(e => drawEdge(e));  // edges first, under nodes
  nodes.forEach(n => drawNode(n));  // nodes on top
}
```

The `draw()` function first clears the canvas with `ctx.clearRect(0, 0, W, H)`. It draws the edges next and the nodes last, so the edges lie under the nodes. The intern needs the same order.